A systems administrator at a university press already has a script that collects the organization's Claude chats and files. For the audit record of events, he has been planning a second, manual process, and he dreads reconciling two sets of results.

His existing route can cover both. The Claude Compliance API, which lets an organization programmatically pull activity feed events, chat data, and file content, includes audit log events as well. With those events in the same API, the organization gets a full view across all of its Claude deployments. The Claude Help Center article "How to access audit logs" shows which events audit logs record, and the endpoints are described on Claude Platform Docs. The API is available to Enterprise plan organizations and to Claude Platform customers in Claude chats; dedicated government deployments such as Claude for Government use a separate Compliance API.